An expedition-planning app for mountaineers had to alter a tool in the middle of a live route discussion on Claude Opus 5.6. The developer applied a workaround to one request, saw it succeed, removed it, and got the 400 error back.

The error comes from the prefix check, which fails when the `system` prompt, `tools`, or messages before a returned thinking block have changed. The setting that makes the Messages API drop the failing blocks must go on each of the conversation's remaining requests. Send the header `anthropic-beta: thinking-binding-controls-2026-08-01`, and add `block_binding` inside `thinking`, next to any `display` setting:

```json
{
  "thinking": {
    "type": "adaptive",
    "block_binding": { "prefix_mismatch_behavior": "drop_block" }
  }
}
```

Each request then succeeds without the reasoning held in the dropped blocks. Treat `"drop_block"` as a stopgap for this one discussion, because dropping blocks can raise output tokens.